A developer at a bike rental shop has a working Claude API assistant in Python that can tell customers the current date and time. The owner now wants it to set pickup reminders too, and the developer wonders where to begin.

This is a job for tool use, in which Claude asks the application to run a function. The core infrastructure is already there: a conversation loop (`run_conversation` in the Claude Academy course "Building with the Claude API") and a tool router (`run_tool`), which sends each call to the right function. With both in place, a new tool takes four steps:

1. Create the tool function implementation, such as `set_reminder`.
2. Define the tool schema, such as `set_reminder_schema`, which describes the tool to Claude.
3. Add the schema to the tools list in `run_conversation`.
4. Add a case for the tool in `run_tool`.